Sofia switched on Claude Code's sandbox on a freshly built Linux workstation and assumed it was protecting her. Weeks later she discovered that the machine lacked dependencies the sandbox needs, and nothing on screen had told her.

That silence was a security bug. Before the fix, Claude Code silently disabled the sandbox when `sandbox.enabled: true` was set but dependencies were missing. Claude Code 2.1.78, released March 17, 2026, fixed it by showing a visible startup warning in that case, so Sofia should update to at least that version and read what appears at launch.

If she wants a hard stop rather than a warning, version 2.1.83 (March 25, 2026) added the `sandbox.failIfUnavailable` setting, which exits with an error when the sandbox is enabled but cannot start, instead of running unsandboxed.